**The Rate Limits tab in Anthropic's Developer Console**

The Rate Limits tab of Anthropic's Developer Console is the place to view API rate limits, according to a reference answer in the evaluation set of the July 2024 Claude Cookbook guide "Retrieval augmented generation". It is a dedicated tab in the console interface. In the same evaluation, an answer that called the interface "Claude Console" was accepted as equivalent.